Five questions about any Skill in the Claude API's beta Skills feature (packaged instructions, code and resources) are answered by its metadata, as laid out in the Claude Cookbook's October 14, 2025 tutorial. How its folder is structured appears under `directory`. What it does is recorded in `description`. The label meant for people to read is `name`. Which release is meant, given as a version number or "latest", is `version`. The unique identifier, with values like "pptx" and "xlsx", is `skill_id`.